Carlos, an operations manager at a construction firm, expected written notes from Monday's planning call and never got them. He asks his workspace administrator whether the note-taker ever started.

The Claude Meetings assistant joins a meeting on a member's behalf as a separate participant and writes its notes to a Claude project. The Claude Compliance API's activity feed traces what it did:

- `meeting_assistant_started`: it was started for a meeting.
- `meeting_assistant_stopped`: a member or the service stopped it.
- `meeting_assistant_access_failed`: a request to start or stop it was refused.
- `meeting_notes_distributed`: its notes were distributed after the meeting, or could not be.

Because the last type covers both outcomes, its presence alone does not confirm delivery.

```http
GET /v1/compliance/activities?activity_types[]=meeting_assistant_started&activity_types[]=meeting_assistant_access_failed&activity_types[]=meeting_notes_distributed
```